The rewind menu in Claude Code, opened with `/rewind`, lists the prompts you sent in the session and shows a count of file changes under each one. That count covers changes to files Claude had already edited, regardless of what made the changes. As a result, a prompt in which a shell command modified one of those files also lists file changes.